**Q: New to this. What are the steps to start making designs with the Moda plugin for Claude?**

There are three, in the order that Moda's Claude marketplace listing gives them. First you connect Moda. Next you add your brand, a step that fits the listing's promise of on-brand work. Then you create, which means asking Claude for the design you want, such as a presentation, a sales one-pager, a Meta ad, or a landing page. The listing sums up the sequence in one line: "Connect Moda, add your brand, and create." Adding the brand comes before creating in that sequence, so a new user would set it up ahead of the first request to Claude.